Rule R5, "Required pedagogical infrastructure," in the science reference of Anthropic's `k12-lesson-differentiation` skill lists five elements that every differentiated science lesson must include. They are a formative check, an anchor activity, flexible-grouping language, per-level misconception notes, and a sensemaking conflict prompt. All five are mandatory, and Claude embeds them inline within the teacher-facing lesson plan it produces.